**When the picture itself stops the shader**

Lighting filters and `feTile` are examples of SVG content that prevents a Claude Code mod's shader from running over its backdrop in the Claude Desktop Code tab, leaving only the static picture. To confirm this cause, temporarily swap in a picture that is nothing but one rectangle. A shader that starts working points to your artwork, which you then restore minus the blocking parts. The `glow` example mod supplies such a picture in a JavaScript constant named `STILL`:

```javascript
const STILL =
  '<svg xmlns="http://www.w3.org/2000/svg"' +
  ' viewBox="0 0 1 1" preserveAspectRatio="none">' +
  '<rect width="1" height="1" fill="#1a3a9c"/>' +
  '</svg>'

Svg({ source: STILL, alt: 'A dark blue background' })
```